**`cargo add anthropic --features opentelemetry-0_33`**

`cargo add anthropic --features opentelemetry-0_33` installs the Anthropic Rust SDK with the feature used for OpenTelemetry tracing.

```bash
cargo add anthropic --features opentelemetry-0_33
```

Where the application doesn't use the OpenTelemetry SDK yet, three crates add it with a console exporter that prints spans:

```bash
cargo add opentelemetry@0.33 opentelemetry_sdk@0.33 opentelemetry-stdout@0.33
```

Their version has to be the one named by the feature: `0_33` in the feature's name calls for 0.33.